**I'm on call and inherited a service that signs in to the Claude API with Idira SWA. It started throwing `authentication_error`. Where do I begin?**

Open the **Authentication events** tab in the Claude Console. The service trades a JWT-SVID, the short-lived identity token from Idira Secure Workload Access (SWA), for an Anthropic access token through Workload Identity Federation. When that exchange fails, the result is a `401` `authentication_error`, and the tab gives the specific reason. These four each have their own fix:

- `jwt_issuer_mismatch`
- `jwt_kid_not_in_jwks`
- `match_subject_prefix`
- `jwt_lifetime_too_long`

The first two send you to the issuer URL, the third to the rule's `subject_prefix`, and the fourth to the token's lifetime. Other reasons can appear as well. A problem such as a missing token file occurs on the SDK side, before any exchange.